# How to Document Inputs in a Comparable Company Spreadsheet

These steps follow the comps-analysis skill in Anthropic's anthropics/financial-services repository, which guides Claude in building peer-comparison spreadsheets. A hard-coded input is a number typed into a cell rather than calculated.

1. **Choose where the data comes from.** When S&P Kensho MCP, FactSet MCP or Daloopa MCP is available, pull from it. If none is, use Bloomberg or SEC. List the sources in the notes section.

2. **Type every raw number before writing a formula.** Inputs are blue and formulas are black. Once the blue text is complete, build the formulas one row at a time and test each one, beginning with margins, moving on to multiples such as EV/Revenue, and adding cross-checks.

3. **Attach a comment to each hard-coded cell** (right-click the cell, then Insert Comment). For sourced data, state exactly where the figure came from. The skill's examples include:
   - "Q4 2024 10-K filing, page 42, line item 'Total Revenue'"
   - "Bloomberg Terminal - MSFT Equity DES, accessed 2024-10-02"

4. **Explain assumptions in the same way.** One of the skill's examples reads: "Assumed 15% EBITDA margin based on peer median, company does not disclose".

5. **Add hyperlinks when possible.** Right-click the cell, choose Link, and paste the URL of the SEC filing, data source or report.

The skill's stated reason for this work is that it enables audit trails, data verification, assumption transparency and future updates. Skipping a comment counts as a mistake, as does leaving out an available hyperlink or using outdated data without disclosing it. The same list of mistakes covers scope: including too many metrics without clear purpose, and including non-comparable companies with different business models.